Cutting anti-money laundering (AML) investigations from days to minutes is the aim of an agent that Anthropic is building with a partner, by that partner's account. Credit decisioning, fraud prevention and deposit retention agents are to follow, sparing the partner's clients from building such infrastructure on their own. The partner is FIS, which called Anthropic "the clear choice" of provider for its AI agents and describes itself as central to how money moves for thousands of financial institutions worldwide.